**Writing raw HTTP calls for a museum guide backend**

An engineer is building the backend for a museum's audio-guide app and prefers plain HTTP requests. She wants Anthropic to host the agent that drafts exhibit descriptions, and she needs to know the release status of that service and how requests opt in to it.

The service is Claude Managed Agents, which replaces a hand-written agent loop with managed infrastructure. It is in beta, and its beta header is `managed-agents-2026-04-01`. That exact string is the value she needs for her Managed Agents requests. The beta status also shows in the Python SDK, where the calls sit under `client.beta`: `client.beta.agents.create()` defines an agent and `client.beta.sessions.create()` starts a session. Their HTTP equivalents are `POST /v1/agents` and `POST /v1/sessions`.